**Q: If `anthropic_models` shows web search as supported for a model, I can use any version of the web search tool with it, can't I?**

Not necessarily. In the `anthropic_models` data source of the Anthropic Terraform provider (`anthropics/anthropic`), web search support is true when the model supports at least one version of the web search tool, which does not have to mean every version. The code execution tool follows the same rule. The two read-only Booleans are:

```
items.capabilities.server_tools.web_search.supported
items.capabilities.server_tools.code_execution.supported
```

A true value at either path tells you that some version of that tool is supported by the model. It does not confirm the particular version you plan to use. Separately, a supported tool can still be rejected for your organization, for example when an admin has turned web search off.